**AI Fluency Index: iteration and directing Claude**

The AI Fluency Index, Anthropic's February 2026 study, compared Claude.ai conversations in which users iterated, meaning they built on earlier exchanges to refine their work, with conversations in which they did not. Three behaviors for directing Claude were more prevalent with iteration:

- Clarifying the goal: 54.5% with iteration, 30.9% without
- Providing examples: 44.4% with iteration, 21.8% without
- Specifying a format: 32.4% with iteration, 16.1% without